Nobody set a location when building the release-notes drafting agent at a mobile game publisher. It runs on Claude Managed Agents, and a new maintainer wonders what decides where its model calls execute and where its data sits.

For model calls, the answer is the workspace. An agent can pin a geography through `inference_geo` in its model configuration, but an agent without a pin follows the workspace's default inference geo (`default_inference_geo`) on each model request. To make the agent independent of that default, the maintainer adds a pin such as `"us"`, or overrides the value when creating a session.

Storage follows a separate setting. Managed Agents respects the workspace geo configured in the Claude Console, which controls where data is stored at rest and where endpoint processing occurs. Currently `"us"` is the only workspace geo available.